A data engineer's parser searches Claude's reply for a matching pair of `<summary>` tags and finds only the opening one. His request to `claude-sonnet-5-5` sets `stop_sequences=["</summary>"]`, and a stop sequence, the string that ends generation, trims that closing tag from the text.

The Claude Cookbook guide "Summarization with Claude" therefore splits on the opening tag alone. In the Anthropic Python SDK:

```python
def get_text(response):
    text_blocks = [block.text for block in response.content if block.type == "text"]
    if not text_blocks:
        raise ValueError(f"No text block in response (stop_reason={response.stop_reason})")
    return "".join(text_blocks)

summary = get_text(response).split("<summary>", 1)[-1].strip()
```

The `get_text` helper concatenates the response's text blocks. It avoids indexing `content[0]` because current models may return a leading thinking block, and it raises an error when no text exists, for example when the whole `max_tokens` budget went to thinking. The split then drops everything up to and including `<summary>`.